The owner of a twelve-person fabrication shop has no systems hooked up to Claude. He has a text message from his inspector describing a bad weld flange and a copy of the drawing, and he wants a formal report today.

That is enough for the `ncr-writeup` skill in the Claude for Manufacturing plugin. The skill writes nonconformance reports (NCRs), and it runs on a pasted finding and an uploaded drawing with no connector at all. A connector is a link to a plant system such as the ERP or a document library. He pastes the message, uploads the drawing, and says something like "write up this nonconformance." Without an inspection export, the skill works from the finding as described, and the measurements in the NCR are whatever the inspector reports.